To decide whether a retrieval augmented generation (RAG) pipeline answered a question properly, the Claude Cookbook's RAG guide (July 2, 2024) has a Claude judge set the generated answer against a reference answer. The judge, Claude 3.5 Sonnet in the recorded run, returns both a written reason and a true-or-false verdict. These arrive as XML: the reason goes in `<explanation>`, the verdict goes in `<is_correct>`, and a `<content>` element wraps the two.

```xml
<content>
<explanation>The generated answer is incorrect...</explanation>
<is_correct>false</is_correct>
</content>
```